**`inputRequests` is a map**

`inputRequests` is the field in which a Model Context Protocol (MCP) server lists the requests a client needs to answer, such as an elicitation (a server request for more information). MCP proposal SEP-2322, created 2026-02-03, defines it as a map, with keys such as `github_login`. The alternative was a single object told apart by an internal field like the elicitation ID. A map's structure already guarantees that keys are unique, so SDKs and applications need no explicit conflict checks. The current MCP specification governs any later changes.